**Version requirement for `input_tagging`**

The `input_tagging` key, which has the Claude apps gateway add input tags for an Amazon Bedrock guardrail, requires Claude Code v2.1.316 or later on the gateway server. The enclosing `guardrail` block arrived earlier, in v2.1.281, so a gateway can accept the block and still lack the key. A gateway on a version without it exits at startup and reports:

```
Unrecognized key(s) in object: 'input_tagging'
```